**The agent saved correctly, yet the session returns a 400**

An agent's web tool domains can pass validation on the agent and still stop a session from starting. In Claude Managed Agents, which takes the `managed-agents-2026-04-01` beta header, session create and session update requests perform one more test if the cloud environment has `limited` networking. Entries in `allowed_domains` on an enabled `web_search` or `web_fetch` tool have to fall within the hosts that the environment permits. The remedy is to remove the entry from the tool or to add the host to the environment's `allowed_hosts`.